**Exactly which parameters hit our token endpoint during the exchange step, and how much can I change? Experienced with OAuth, new to self-hosted Claude Managed Agents.**

Out of the box, a server using the `oauth_exchange` credential supplier sends the token endpoint two things: `grant_type` and the assertion, which is the signed statement that your callback returned.

An endpoint that requires more can be satisfied by adding `client_id`, `scope`, `params`, or `auth` under `exchange`.

When those four fields still can't express the request, drop the `exchange` block altogether. Your callback then obtains the access token itself and returns it in the `assertion` field of its reply. The server forwards that value to the model gateway, so the whole token flow lives in your code.